**Stream closed, so the agent finished?**

*My Python `for event in stream` loop ended during a long job on our self-hosted Claude Managed Agents server. I never saw an idle or terminated event. I assumed the stream stays open as long as the agent is busy.*

That assumption doesn't hold. The server can close a session's event stream once 10 minutes pass without an event, and this can happen while the agent is still at work. A closed stream therefore doesn't prove that the turn ended.

A basic loop over `client.beta.sessions.events.stream(session_id)` won't reconnect for you, so add reconnection for long jobs. Keep in mind that a newly opened stream delivers only events that come after it opens.